**How to debug a responsive layout that breaks at one width**

These steps follow the manual debugging process that Anthropic describes in "Build responsive web layouts" (October 10, 2025).

1. **Find the failing width.** Open the browser dev tools, switch to responsive design mode and drag the viewport width until you reach the exact pixel where things go wrong.

2. **Inspect the elements.** Examine their computed styles and trace how the constraints of parent containers affect child elements.

3. **Look for combined causes.** A layout that overflows at 843px might not be the result of a single CSS rule. Parent container widths, child element padding and font-size calculations can produce a fault that surfaces only in combination.

4. **Translate framework classes.** Bootstrap and Tailwind supply responsive classes, such as `col-md-6` or `lg:flex-row`, that apply styles at predefined breakpoints without any media query being written by the developer. A card grid may be marked up like this:

```html
<div class="grid grid-cols-1 lg:grid-cols-3 gap-4">
```

Since the underlying CSS is abstracted away, explaining a break in a Tailwind layout requires converting the utility classes back to their CSS properties and then reasoning about how those properties interact.

5. **Re-test after every fix.** Check multiple viewport widths to confirm that the change has not introduced new issues elsewhere in the responsive range.

**Warning.** A simulator such as the one in Chrome DevTools only approximates real hardware. It can miss cramped touch targets, along with viewport height variations caused by notches, dynamic toolbars and soft keyboards. One example is a fixed-position footer that passes in Chrome's emulator but might hide important content when the address bar of iOS Safari expands.